**An internet provider's forecast that missed**

A regional internet provider pointed its troubleshooting bot at a newer Claude model and left the system prompt exactly as written for the old one. Tickets get resolved as often as before, yet each one costs more than finance predicted.

The carried-over prompt is a likely cause, because prompts written for an older model make a newer one over-work. Anthropic measured this in its support-desk evaluation: prompts carried over unaudited cost noticeably more per ticket on the newer model, with no change in accuracy. The audited versions were cheaper, and in one migration they were also more accurate.

The fix is to run the `prompt-audit` subcommand, which reviews prompts, skills and tool descriptions, then test its proposed diff against the provider's eval. Anthropic's result is directional and not a guarantee, so the provider's own cost per completed ticket decides whether the change stays.